**File descriptor 3 and wrapper scripts**

File descriptor 3 has to stay attached in any wrapper script used with a Claude Code self-hosted runner. Confirm this when the runner's log has no `auto mode server check` line, the entry that reports whether auto mode's server-side review reached a session. It is the third check, after the session's mode and version and the proxy or gateway. Self-hosted environments are in public beta on Team and Enterprise plans. The test requires v2.1.341 or later on the runner and in the session.